**Choosing a Claude Haiku 4.5 model ID on Amazon Bedrock**

Amazon Bedrock serves Claude Haiku 4.5 in two ways, and each way has its own model ID. The first is the main Amazon Bedrock offering. The second is the `bedrock-runtime` endpoint, which is the home of the InvokeModel and Converse APIs. Before you write a model string into your configuration, find out which of the two your code talks to.

| Where the request goes | Model ID to send |
| :---- | :---- |
| Amazon Bedrock | `anthropic.claude-haiku-4-5` |
| Amazon Bedrock `bedrock-runtime` (InvokeModel, Converse) | `global.anthropic.claude-haiku-4-5-20251001-v1:0` |
| Claude API, for comparison | `claude-haiku-4-5-20251001` |

*If your application calls InvokeModel or Converse,* it is using `bedrock-runtime`. Claude Haiku 4.5 is offered there, and the endpoint identifies it in Bedrock's own style: `global.anthropic.claude-haiku-4-5-20251001-v1:0`.

*If your application uses the main Amazon Bedrock offering,* the shorter `anthropic.claude-haiku-4-5` is the right value.

*If you are porting code from the Claude API,* replace the model string. The Claude API ID `claude-haiku-4-5-20251001` appears inside the `bedrock-runtime` ID, but the two differ: the Bedrock-style form adds `global.anthropic.` at the front and `-v1:0` at the end.

One more consideration applies to a new project. Claude Haiku 4.5 has the status Active (legacy), and its retirement will come not sooner than October 15, 2026. Claude Haiku 5.5 is the current Haiku model, and Anthropic suggests considering a migration to it.